**Q: I send Claude Messages API requests on behalf of a customer and got `linked_organization_spend_limit_reached`. That means they've run out of credit, right?**

Possibly, but that is only one of two explanations. The Claude Messages API returns `linked_organization_spend_limit_reached` with HTTP status 402 when the organization linked to the request's user profile has either reached a spend limit that it set for itself or lacks the credit to cover the request. The response does not say which of the two applies, so telling the customer that their credit is gone could be wrong.

The limit or balance in question belongs to the linked organization, meaning the one tied to the request's user profile. The code appears as the value of `error.details.error_code` in the body returned by `POST /v1/messages`.